**Managing spend limits, roles and plugins from Ruby**

Listing spend limits from Anthropic's Ruby SDK arrived with release 1.76.0, one of two releases on 2026-09-30. The other one covered far more administration work: usage and cost reports per user, Plugins and Plugin Marketplaces, removal of a plugin's org-wide installation setting, and Claude Enterprise analytics, spend limits, and role-based access control (RBAC) groups and roles, added to the Admin API. That earlier release, 1.75.0, also moved the Organization API endpoints to general availability.